`content` and `is_error` are optional fields on the two tool result events of Claude Managed Agents (beta, Claude API): `agent.tool_result`, for agent tool executions, and `agent.mcp_tool_result`, for MCP tool executions. `content` is an array whose items can be text blocks, image blocks, document blocks or search result blocks. `is_error` is a boolean or null. Since both fields are optional, code reading these events from `GET /v1/sessions/{session_id}/events` has to allow for either one being absent.